Custom UI is a valid ground for promoting an action to a dedicated tool in a Claude API agent, because the harness (the developer code handling Claude's tool calls) can then render that specific action. Claude Code supplies the example. It promotes question-asking to a tool, which allows the question to be rendered as a modal and to present options to the user.